Operations and lifecycle is one of the domains into which the CockroachDB plugin for Claude Code sorts its structured skills. Under this heading the plugin's listing in the Claude plugin marketplace names cluster provisioning, maintenance, upgrades and health reviews. The domain is one of 9 operational domains, which together hold the 22+ skills that ship with the plugin.